`settings_history_limit_exceeded` is an error that the beta Claude Code Managed Settings API returns with HTTP status 400. It means the organization has reached its settings history limit, which is a cap on the stored versions of its settings documents. Nothing in the API or in claude.ai lowers the count, so the organization has to contact support.